A marketing operations analyst has cleaned up duplicate lists before and is wary of letting an assistant change shared records. He asks what happens when a rep tells Claude to save five contacts into a new group.

The saving rules in the account-research skill of the Common Room plugin, in Anthropic's knowledge-work-plugins repository, answer him. Claude is told to ask before every write and show what will be written: the records, the fields and values, and any segment. Before creating a segment, it looks for an existing one with commonroom_list_objects.

One behavior deserves his attention. Contacts and organizations in Common Room upsert, meaning that saving one that already exists updates it. Afterward, Claude reports what was saved and anything rejected, with the reason, so the rep knows if only four of the five went through.